**`output_config.format` cannot be combined with Claude citations**

`output_config.format` is the Claude API parameter for structured outputs, which hold a response to a strict JSON schema. It is incompatible with citations. If a request includes it, or the deprecated `output_format` parameter, while citations are enabled on any user-provided `document` block or `search_result` block, the API returns a 400 error. Citations require citation blocks to be interleaved with text output, and the strict schema constraints of structured outputs do not allow for that arrangement.